**Briefing: Anthropic's Guide "Building AI agents for the enterprise"**

**Publication.** Anthropic announced the guide in an article of the same name dated April 30, 2026. The stated subject is how leading organizations are using AI agents to transform their work and how Claude Cowork, an Anthropic product, brings these capabilities to every team.

**Structure.** The guide is organized around three pillars of enterprise AI transformation. Anthropic said it put the guide together to help leaders chart this path.

**Companies featured.** Examples and customer stories come from three organizations: L'Oreal, Lyft, and Rakuten.

**Practical material.** Three kinds of advice are listed among the contents:

- On people, the guide gives best practices for upskilling employees with AI that reflects how the organization actually works.
- On processes, it shows examples of how organizations can compress information-dense processes without sacrificing human-in-the-loop judgement and expertise.
- On products, it provides guidance for building new product capabilities that "generate revenue, not just reduce cost."

**Role of Claude Cowork.** The guide describes how to extend agentic AI capabilities to every team in an organization by using Claude Cowork, without requiring a custom build for each team. It also contains a deployment framework for rolling out Claude Cowork, and that framework spans six months.